An application that keeps calling a Claude model after Anthropic retires it will see those requests fail, because a retired model is no longer available. For example, `claude-3-haiku-20240307` was retired on April 20, 2026, and can no longer serve requests on Anthropic-operated platforms. On the Claude API, the failure arrives from the Messages API with HTTP status 404 and the error type `not_found_error`.